The `input_transformations` array is carried by the `Message` object inside `message_start`, the first event of a Claude Messages API stream, when the request sends the `thinking-binding-controls-2026-08-01` beta header. It can show up a second time. If a server-side fallback occurs mid-stream, the final `message_delta` event repeats the array, and that copy holds the entries of the serving model.